The timing of a mark can explain why a feature covered by a customer's approval isn't turning on. A platform offering Enterprise Frontier Safeguards (EFS) should look back at whether it marked the customer during a period when the zero data retention (ZDR) terms were the only ones it had. A mark from that period can hold the customer's status at `pending`, and it leaves the `storage` feature `inactive`.